Anthropic's `mcp-tunnel` Helm chart puts the MCP tunnel stack onto a Kubernetes cluster in the form of a single Deployment. That Deployment is attached to a tunnel in one of two ways: the chart's setup hook creates a new tunnel, or the chart connects to a tunnel that was already created in the Claude Console. MCP tunnels on Claude Platform are in research preview, so access has to be requested at https://claude.com/form/mcp-tunnels before you can try them.